"What legal agents inherit from coding agents: lessons from Legora" is a session from Code with Claude, given by Jakob Emmerling, a Staff Software Engineer at Legora. Its subject is Legora's legal-AI agent and the three patterns that shaped it. The first pattern covers what Legora could reuse from coding agents, the second covers what the company had to translate, and the third covers what it had to invent.